A picture that measures 7 MB once base64-encoded fits on the Claude API and on Claude Models on Google Cloud (Google managed), which both allow 10 MB (base64-encoded) per image. That same picture is too large for Amazon Bedrock, whose cap is 5 MB (base64-encoded). Uploads on claude.ai may reach 10 MB each. Separately from file size, Claude's maximum image dimensions are 8000x8000 px.